An import error stops a hobbyist's Python script for tracking board-game restocks on its second line:

```python
from anthropic import Anthropic
from example_browser_provider import ExampleBrowser
```

Nothing is wrong with the environment. In Anthropic's examples for the browser toolset, a beta class in the Python and TypeScript SDKs, this provider is made up. The placeholder names are `example_browser_provider` in Python, `example-browser-provider` in TypeScript, and the class `ExampleBrowser` in both.

They mark where a real driver belongs, a driver being the component that operates the browser on Claude's behalf. The hobbyist picks an actual provider, swaps in that provider's package name and driver class, and sets them up as the provider's own docs describe. The rest of the pattern carries over: the driver instance is passed as the `tools` entry of the tool runner.